**Q: What does Anthropic's Marketing Material Self-Review Tool catch? Is it just a pass or fail?**

The output is more graded than pass or fail. The Marketing Material Self-Review Tool, a Claude-powered check that Anthropic's go-to-market employees run on their drafts, flags issues such as publicity rights concerns, overstated claims, and statistical accuracy problems. Every flagged issue gets a risk label of low, medium, or high. According to Anthropic, the tool also suggests fixes, and it does so before the marketer submits a formal review ticket to the legal team.